Librarians at a university help desk use an assistant that searches the catalogue, checks holds, and then answers. The developer wants to write the back-and-forth with those lookups by hand, yet patrons should still see Claude's words appear live instead of waiting on a blank panel.

The TypeScript SDK pattern for this on the Claude API is called the Streaming Manual Loop. It combines `stream()` and `finalMessage()` with a tool-use loop, where a tool is a function, such as the catalogue search, that Claude can ask the app to run. Each pass opens `client.messages.stream(...)`, so text can be shown as it arrives, for example through `stream.on("text", ...)`. Awaiting `stream.finalMessage()` then gives the complete `Anthropic.Message` for that turn, which the loop works from when handling tool calls.

The SDK also has a tool runner that accepts `stream: true`, a separate way to stream with tools.